Two teams revise their tools while adopting Claude Sonnet 5.6 on the Messages API. The team leaving Sonnet 4.6 can make the revision as it switches, as can anyone leaving Sonnet 5, Sonnet 4.5, Sonnet 4 or Haiku 4.5. It should also drop the failing blocks wherever a conversation already contains blocks from a model with preserved thinking. The team leaving Sonnet 5.5 should reserve the revision for new conversations, and the same holds for Haiku 5.5. System prompt changes work alike. Thinking blocks from those two models are subject to the prefix check, which verifies that earlier content is unchanged.